In Anthropic's Python async tool loop tutorial for the Claude Messages API, a pause can last up to 600 seconds in one case and up to 30 minutes in another while a background tool runs. An application that accepts further user input should cut either pause short when a user message comes in. The longer pause is the one after Claude ends its turn; the shorter one, in which a `wait` call is left unanswered, is called a hold.